A hobbyist is writing a terminal text-adventure game in Python, with Claude as the narrator. She wants the narration to print progressively and has started writing her own parser for the raw network events.

The Anthropic Python SDK gives her the text directly. `client.messages.stream()` is a context manager, opened with a `with` statement, and the stream that it yields has a `text_stream` iterator that produces the response text piece by piece:

```python
import anthropic

client = anthropic.Anthropic()

with client.messages.stream(
    max_tokens=1024,
    messages=[{"role": "user", "content": "Hello"}],
    model="claude-opus-5-6",
) as stream:
    for text in stream.text_stream:
        print(text, end="", flush=True)
```

This request goes to Claude Opus 5.6 through the Messages API. In the `print` call, `end=""` joins the fragments without added line breaks, and `flush=True` sends each one to the terminal immediately.